**Retrospective: how the tutoring app reached its latency goal**

**Goal.** Our tutoring app calls the Claude API for each explanation. We wanted p90 under 10 s, meaning nine in ten tasks finish within ten seconds.

**First assumption.** We already streamed responses and used prompt caching, so we asked `/claude-api latency-optimize`, the latency subcommand, what was left. It skipped any lesson on streaming or caching, but it checked our logs to confirm both worked before looking further; cache reads above zero were the evidence for caching. It then listed the remaining changes a line each, and the paid one came last, marked as costing more.

**Second assumption.** We expected fast mode to be the answer and asked whether it was worth it for us. The first sentence of the reply said whether it was likely worth *measuring* in our code, and why. It gave no verdict, since nothing had been timed. Cost sat beside the possible gain, our files were untouched, and the reply closed with a single priced offer to measure.

It also pointed out an alternative. Task time is approximately calls × time to first token + output tokens ÷ output speed + everything else. Fast mode costs money and acts on the middle term. Producing fewer output tokens shrinks that same term and adds no cost, although the eval still has to show that quality held.

**Working to the number.** Once we stated the target, the metric and percentile were taken from our words. The subcommand checked that our timing data could show a p90 at all, started with the changes that move it, and said plainly for each result whether it met 10 s. When one did, continuing was left to us, and we stopped there.